**Checking whether Anthropic has verified a plugin developer's identity**

When Anthropic has verified a developer's identity, a plugin from that developer can show it in the Claude marketplace through a listing field called the developer tier, set to "Verified". The tier is defined in terms of who the developer is. One plugin whose listing shows this tier is the connector between Claude and Nulab's Backlog, named Backlog MCP Server.